**Q: I'm about to wrap up my first Python MCP server. Is there anything I should check about what the tools send back to the agent, errors included?**

There are three relevant items in the Strategic Design checklist of the Python guide in Anthropic's mcp-builder skill (anthropics/skills repository), which is meant to be reviewed before finalizing an implementation. Response formats should optimize for agent context efficiency. Human-readable identifiers should be used where appropriate. Error messages should guide agents toward correct usage.

The guide's example server includes code along these lines. Its markdown search results list each user by name alongside the ID. On a 404 status it returns "Error: Resource not found. Please check the ID is correct.", which tells the agent what to check next.